**Q: We have 40 linked customers, but my usage pull grouped by profile returned 31 profile IDs plus one row with no ID. Did nine customers get lumped into that row?**

No, these are two separate behaviors. When you group Usage and Cost Analytics API data by `user_profile_id`, a profile gets a row only if it had usage during the requested time range. The nine missing profiles had none, so they have no row at all.

The row whose `user_profile_id` is null holds two other things: usage that named no profile, and usage that's metered outside requests, such as code execution container time. To show all 40 Linked billing customers (Linked billing is part of the Claude Platform OAuth beta), start from your stored profile IDs and match the rows to them.